**Q: I always package Gradle projects with `./gradlew jar`. That should work for the Kotlin MCP tutorial client too, shouldn't it? I'm also seeing JDK version errors.**

`./gradlew jar` is the wrong task for this project. The Model Context Protocol (MCP) Kotlin tutorial client runs from a shadow JAR, a JAR that includes all of its dependencies, and you create it with either of these commands:

```bash
./gradlew build
./gradlew shadowJar
```

The file to run with `java -jar` is then `build/libs/kotlin-mcp-client-0.1.0-all.jar`, followed by the path to your MCP server. The JDK errors have a separate fix: make sure that your installed JDK is version 17 or higher, and install a newer one if it isn't.